An application that calls several Claude models has several retirement timelines to track. For Claude Sonnet 5.5, a legacy model that is still available, retirement is set for not sooner than September 28, 2027. To check where any other Claude model stands in its lifecycle and what retirement commitment applies to it, a developer opens "Model deprecations" on Claude Platform (https://platform.claude.com/docs/en/about-claude/model-deprecations).